**After I ran `/rename` in Claude Code, my terminal tab lost the auto-written title I liked. Can I keep that title and still have a session name?**

You can. Claude Code normally titles the tab with text it generates from your conversation, then switches to the session name once you assign one through `/rename` or `--name`. The Boolean `terminalTitleFromRename`, `true` by default, is responsible for that switch. Turn it off in any settings file:

```json
{
  "terminalTitleFromRename": false
}
```

The tab then holds on to the generated title even after you name the session. Your name is not discarded, so `/resume <name>` still works and the session picker still finds the session by it.